**Q: Could someone explain what the different nested documents in an Allotrope measurement are for? I keep mixing them up.**

The Allotrope Simple Model (ASM) uses nested documents to group fields by meaning. The field classification guide in the instrument-data-to-allotrope skill, part of Anthropic's Bio-Research plugin, describes three of them. The `sample document` covers what was measured: the sample ID, locations and plate identifiers. The `device control aggregate document` covers how the instrument operated: its settings, parameters and techniques. The `custom information document` is for vendor-specific fields, meaning non-standard fields that don't map to ASM.